A used-car dealership wants Claude to draft the next reply in long SMS threads. The histories are messy: a salesperson often opens the thread, then sends two more texts before the buyer answers. An older helper function pads the gaps with fake "OK" lines so the two sides alternate, and it inserts a dummy buyer greeting at the top.

That padding addressed restrictions that the Messages API loosened on October 8, 2024. From that date, consecutive `user` messages, or consecutive `assistant` messages, were combined into a single message instead of causing an error. The first input message also no longer had to have the `user` role. The developer can map buyer texts to `user` and salesperson texts to `assistant`, send them in their real order, and delete the filler code. Adjacent same-role texts reach Claude merged as one message.